A library's IT developer is having Claude update records in a desktop cataloguing program. Requests for different actions arrive from Claude, and he needs a tidy way to send each one to the right function.

In the Claude API's computer use tool (`computer_toolset_20260801`), each call is a `tool_use` block. Its `name` is the member, meaning the individual action such as `screenshot`, `left_click` or `type`, and its `input` holds the arguments. A Python handler dispatches on the name and reads the input:

```python
def handle_computer_action(name, tool_input):
    match name:
        case "screenshot":
            return capture_screenshot()
        case "left_click":
            return click(tool_input.get("coordinate"))
        case "type":
            return type_text(tool_input["text"])
    raise ValueError(f"Unknown or unimplemented member: {name}")
```

He calls it as `handle_computer_action(block.name, block.input)`. The helpers `capture_screenshot`, `click` and `type_text` are his own functions. The final `raise` covers unknown or unimplemented members, and the calling code can catch it and report an error result to Claude.